**Everything here already runs on Kubernetes**

Farid's platform group operates an Amazon EKS cluster and has no plans to adopt ECS. He needs to get settings and credentials into a pod for Claude apps gateway, the private HTTPS endpoint that developers sign in to before Claude Code reaches Amazon Bedrock.

The EKS track of Anthropic's AWS example uses mounts. `gateway.yaml` is mounted from a ConfigMap, and the secrets appear as files at `/secrets`, which the config references with `${file:/secrets/...}`:

| Field | EKS value |
|---|---|
| `oidc.client_secret` | `${file:/secrets/oidc-client-secret}` |
| `session.jwt_secret` | `${file:/secrets/jwt-secret}` |
| `store.postgres_url` | `${file:/secrets/postgres-url}` |

Farid has three ways to supply the Kubernetes Secrets. He can source them from AWS Secrets Manager with External Secrets Operator, source them with the Secrets Store CSI driver's AWS provider, or create them directly with `kubectl`. The example shows how the pieces fit and is not a supported production deployment.